An interior-paint consultant bot saves its state after rendering each reply. One afternoon the process crashes between receiving a reply and saving it. On restart, the bot's next request returns a 400 with `error_code` `thread_already_continued`. The bot uses message threads, the Claude Messages API beta (header `message-threads-2026-08-12` on every request), where each response `id` can be continued only once. The saved `id` was already used by the turn that preceded the crash. If the newer response `id` can be recovered, from a log for example, the bot continues from it:

```json
"thread": {"type": "continue", "previous_message_id": "<latest response id>"}
```

If the latest response never arrived or is lost, no API exists to read a thread back. The bot then replays the full conversation from its own copy, with `system` and `tools`, using `"thread": {"type": "create"}`.